**Thousands of short survey comments**

A gym chain collects a flood of one-line member comments and wants each marked as praise, complaint, or suggestion. The developer expects to rewrite her prompt many times, and the project has little money.

Her situation matches the efficiency-first approach to choosing a Claude model, which means starting with a faster, more cost-effective model such as Claude Haiku 5.5 and upgrading only for specific capability gaps. It allows quick iteration and lower development costs, and it is often sufficient for many common applications.

The approach is best for four kinds of work: initial prototyping and development, applications with tight latency requirements, cost-sensitive implementations, and high-volume, straightforward tasks. The comment sorter is an early build, short on budget, and simple work at high volume, so it fits three of the four. She begins on Claude Haiku 5.5 and tests thoroughly.